**Questions and answers: statuses and diff tags in a Claude API latency search**

These answers apply to a measured latency search, where many changes to a Claude API workload are weighed against each other on an eval. Each lever (candidate change) that was looked at gets a status in an options table.

*How many statuses exist?*
There are four, and a lever has exactly one: kept, dropped, can't tell or not tried.

*Can "not tried" stand alone?*
No, a reason always accompanies it. The lever doesn't apply here, is not available, is already in the baseline, was not asked for, has a small expected gain, is above your cost limit, is out of budget, or needs an eval.

*What extra detail goes with "above your cost limit"?*
The entry gives the price. If the user never named a limit and the search used the default one, the entry also says that no extra cost was agreed.

*Does a dropped change still count as measured?*
It does once it has met the eval. A diff's tag follows from the status: kept, dropped and can't-tell changes all carry *measured* after meeting the eval, whatever the outcome was.

*What about a change marked kept that hasn't been through the eval yet?*
Its diff is tagged *quality not checked* until it has. The same holds for dropped and can't-tell changes in that position.

*Which tag does a skipped lever get?*
A not-tried change is tagged *proposed*, whichever of the eight reasons stands beside it.